A new account executive at a logistics software firm has the Common Room plugin installed in Claude and wonders what to type to get a rundown of recent movement across his customers and prospects.

Ordinary questions are enough. The plugin's watchlist skill, which monitors a seller's accounts and champions and ranks what needs action, lists these trigger phrases in its description:

- "what changed on my accounts"
- "anything new on my accounts this week"
- "which of our champions changed jobs"
- "watch these accounts"
- "track my champions"
- "what should I work on today"

The phrases cover both halves of the skill. Some concern accounts, such as web visits, hiring and news, and others concern champions who left or joined a new company. The partner-built plugin lives in the anthropics/knowledge-work-plugins repository.